**Q: Claude Enterprise: someone's invite went to the wrong address. What key permission cancels it, and can that key also see pending invites?**

Withdrawing an invite takes `write:members` on your Enterprise Admin API key. That scope, part of Admin API user management, also creates invites, changes member roles, removes members, and signs members out everywhere. The sign-out-everywhere capability is in beta.

Seeing invites is a different permission. `read:members` lists and looks up both members and invites, and it reads roles along with the permissions they carry. Since `write:members` doesn't cover read endpoints, a script that finds the bad invite first and then withdraws it needs both scopes on its key.